**What stores and searches the embeddings in the Vertex AI course's RAG example**

A retrieval-augmented generation (RAG) pipeline needs somewhere to keep embeddings (numerical vectors that capture the meaning of text), a way to measure how far apart two of them are, and a way to return matching documents. In Claude Academy's course "Claude with Google Cloud's Vertex AI", one custom Python class supplies this basic functionality, and its distance calculations rely on cosine similarity. That class is `VectorIndex`, which acts as the example's vector database.

```python
store = VectorIndex()
store.add_vector(embedding, {"content": chunk})
results = store.search(user_embedding, 2)
```